The technical writer on a logistics team keeps finding that the README describes endpoints as they were several changes ago. Developers edit the TypeScript API files and forget the docs. She wants the README corrected in the same pull request as the code.

Claude Code Action can keep the two in sync. The workflow triggers on `pull_request` with a `paths:` filter, which limits it to changes in matching files, and its `prompt` asks for the update:

```yaml
on:
  pull_request:
    paths:
      - "src/api/**/*.ts"

steps:
  - uses: anthropics/claude-code-action@v1
    with:
      prompt: |
        Update the API documentation in README.md to reflect
        the changes made to the API endpoints in this PR.
      anthropic_api_key: ${{ secrets.ANTHROPIC_API_KEY }}
```

When matching files change, the action detects the `prompt` and runs in agent mode, its automatic mode. Claude updates the README and pushes the changes back to the PR. The action's documentation points to `examples/pr-review-filtered-paths.yml` for this pattern.